**`pip uninstall -y claude-code-sdk` when the package is absent**

`pip uninstall -y claude-code-sdk` is the first step in migrating a Python project from the Claude Code SDK to the Claude Agent SDK, and it removes the old package. If that package isn't installed, pip prints a warning:

```text
WARNING: Skipping claude-code-sdk as it is not installed.
```

The output is expected in that situation and calls for no fix. The migration goes on with the next step, `pip install claude-agent-sdk`.